**I've used several Claude connectors, and I like knowing what shapes an answer. When I ask the Military and Veteran Family Assistant about something like child care, does Claude read anything from its builders first, and can I find out what?**

Yes on both counts. According to the marketplace listing for the Military and Veteran Family Assistant, a request for the kind of help the connector covers, such as child care, schools, jobs or food programs for military and veteran families, leads Claude to first load notes written by the team that built the connector. Those notes are open to you: you can ask Claude what they say. The connector is currently in pilot.